**Designing a telemetry schema for a Claude Fable 5.1 agent. Which fields help explain lost reasoning?**

Preserved thinking invalidates a replayed `thinking` block when the conversation before it was edited. Record these for every request, both in tests and in production:

- the conversation id and turn index
- the number of thinking blocks replayed
- every `input_transformations` entry (the response array reporting affected blocks)
- the `anthropic-thinking-prefix-mismatch` header, if present
- the HTTP status, plus the error text on a 400
- the request id
- a client-side digest of the canonical `system`, the name-keyed `tools`, and `messages` up to each replayed thinking block

The header is unpublished and may change or stop without notice, so the digest is what locates the changed request without it. `drop_block_probe.py` records all of these fields.